**What Major is and who uses it**

Major, according to its Claude Marketplace listing, is a governed platform on which anyone at a company can build, ship and run three kinds of things: internal apps, workflows and AI agents. The listing names operations, finance and go-to-market teams as users, and says they build their own tools with it. "Governed" refers to the role of the IT department, which the listing describes as staying in control.